A second-grade teacher knows that a long sentence can stop her students before they reach the math. She asks how wordy the questions in a check from Claude are allowed to be. Anthropic's `k12-check-for-understanding` skill answers with sentence-length bands in its checklist, applied to every student-facing sentence.

For K–2, the band is about 8 words. For grades 3–5, it is about 12 words with at most one subordinate clause. For grades 6–8, it is about 15 words. The count is taken on the written stems (the question text) and the answer choices, so it applies to what is actually on the page. For her class, each sentence in a question or answer option should run near 8 words.